Tom manages HR for a manufacturing plant and reviews the onboarding plans his two coordinators draft with Claude. He cannot tell which lines came from a real file, which were guesses, and which still wait on the hiring manager.

Those distinctions can be written into a skill, Claude's term for a saved set of instructions for one task. The example `/first-week-plan` skill in Claude Academy's HR tutorial does three things that help a reviewer. It marks anything still to confirm, it cites the files it used, and it lists its assumptions at the end of the plan.

Tom adds those three requirements to the message that asks Claude to create the skill. When a plan arrives, he opens each cited file to confirm that dates, names, and systems match, then asks the hiring manager about each item marked "to confirm."